**Two setup steps before hillclimbing on win rate**

Improving a Claude app round by round against a pairwise judge only works if "win rate" keeps one meaning, and regenerating the baseline's outputs would shift that meaning without warning. So the first step is to write the baseline's outputs to disk a single time and compare every later variant's new output with those saved artifacts. The second step protects the report, which breaks when the reference variant lacks the primary metric: fill the baseline rows with a neutral value like `win = 0.5`. The saved files, for example `baseline/ref/<id>.html`, are the frozen reference.